Before designing dialogue features for a fantasy role-playing game, a solo developer wants proof that her C# project can reach Claude at all. The smallest possible round trip would settle it.

The minimal non-beta request in the Anthropic C# SDK does that, and it compiles as-is in a console project with the `Anthropic` package added:

```csharp
using System;
using Anthropic;
using Anthropic.Models.Messages;

AnthropicClient client = new();

var message = await client.Messages.Create(new MessageCreateParams
{
    Model = "claude-opus-5-6",
    MaxTokens = 1024,
    Messages = [ new UserMessageParam { Content = "Hello, Claude" } ],
});

Console.WriteLine(message);
```

`AnthropicClient` comes from the `Anthropic` namespace, and `new()` with no settings resolves credentials from the environment, such as `ANTHROPIC_API_KEY`. `MessageCreateParams` and `UserMessageParam` come from `Anthropic.Models.Messages`, the non-beta types that match `client.Messages.Create`. Once a message prints, she can replace the greeting with a prompt for an innkeeper's lines.